To read further members after the first page of a Claude Enterprise organization's effective spend limits, look at `next_page` in the response. It is a string or null, and the string is an opaque cursor rather than a page number. Send that string back on the following request to the Claude API's List Effective Spend Limits endpoint (`GET /v1/organizations/spend_limits/effective`) as the `page` query parameter. Claude Console organizations are not supported by this endpoint.